Suppose a property-management firm wants to stop its tenant-notice agent from launching large batch jobs that start many agents, at least until a cost review is finished. An administrator looks for one switch that covers the whole server.

On a self-hosted Claude Managed Agents server, those jobs are dynamic workflow runs, and `workflows.enabled` decides whether agents can start them. Its default is `true`, and its environment variable is `CMA_WORKFLOWS__ENABLED`.

The switch does more than block new runs. Once it is `false`, an agent that has workflows can't start sessions. If the tenant-notice agent has workflows, it would become unavailable for ordinary one-off requests too. The administrator should find out which agents have workflows and read Anthropic's guidance on turning off dynamic workflows first. The change goes in the server's YAML settings file and needs a server restart.